Tool search, the default configuration in Claude Code, lets Claude pick up tools from an MCP (Model Context Protocol) server that finishes connecting partway through a turn. When the connection completes while Claude is working, Claude Code lists that server's tool names to Claude on its next request in the same turn. Claude can then search for those tools and call them without waiting for your next message.